The `wait` tool, part of async tools on the Claude Messages API, is what Claude calls when it has nothing else to do or say until a slow tool's result arrives. The application leaves that call unanswered until the slow tool finishes. During this time no request is open, and the API keeps no connection open, so the waiting happens entirely on the application's side. The call looks like this:

```json
{ "type": "tool_use", "id": "toolu_02", "name": "wait", "input": {} }
```